The drag-and-drop layout of the redesigned Claude Code desktop app applies to every pane. A user can move the terminal, the preview, the diff viewer and the chat, placing them in whatever grid matches how that person works. Anthropic introduced this way of arranging the workspace with the redesign it released on April 14, 2026.